A data-analysis agent for a bicycle retailer has two housekeeping jobs. One rewrites bulky old messages on a timer, and the other asks Claude for a fresh summary whenever the chat passes a size limit. Both can fire while an earlier summary is still being written.

With background compaction, the Claude API beta (header `compact-2026-09-04`) in which a summary request runs while the conversation continues, both jobs have to hold off. While the compaction request is pending, the conversation goes on with the full history under three rules. Each new turn is appended. Nothing already in the history is edited. No second compaction request starts until the pending one has been swapped in or has failed.

For this agent, the rewrite job leaves existing messages alone during that window, and the size trigger also checks that no compaction request is pending.